# A hashed connector name can still be identified

Hashing doesn't fully hide a connector in Claude Desktop on third-party (3P): a person who correctly guesses its name or address can confirm the guess against the hash. Names may also go out in plain form if the connector is one that Anthropic lists publicly, or if a user runs one of the connector's slash commands. Otherwise, connector names, connector addresses, and tool names reach Anthropic as hashes, though for connector and tool names in the Claude tab this needs version 18.19841.1 or later. These values are part of Claude Code's usage telemetry.